**Stopping a whole run versus stopping one agent**

How you halt a Claude Code dynamic workflow changes what reruns on resume. Halt the whole run, and in-progress agents restart from the beginning with none of them recorded as failures. A failure reaches further: the failed agent is executed again, and agents that started after it failed may repeat their work even though they completed. Hitting a usage limit can produce such a failure, and so does stopping a single agent yourself, which you do by selecting it in `/workflows` and pressing `x`.